A youth soccer coach asked Claude Duet for twelve orange training cones from a particular sports shop. The order confirmation shows twenty cones from a different retailer, and he wants the mistake reported to the right people.

Anthropic's Support team is the contact when Claude Duet selects a different product, store, quantity, or option than requested, or when Claude Duet itself doesn't work correctly. He can reach the team through https://support.claude.com/en/articles/9015913-how-to-get-support. He can also tell Claude Duet what happened directly in the chat, and it will pass his report to the team.

To cancel or return the cones, he contacts the store. A problem with the payment itself would go to Link Support, since Link, Stripe's digital wallet, is what Claude Duet pays with. Link is available only in Claude Duet, a research preview for Pro and Max plans in the US, with a US payment method.